**I need to send an announcement to everyone in our Claude for government organization. Do I really have to go card by card collecting addresses?**

No, there is a button for this. In the organization admin portal, go to the **Users** page and select **Copy user email addresses** at the top. A page opens that lists the email address of every user in your organization, which gives you the recipients for your announcement.

Deactivated users are the exception: their addresses are left off that list. If you deactivated someone who left last month, for example, their address won't appear there. To look at deactivated accounts, return to the **Users** page and turn on **Show deactivated** under **Filters**.